**Worked example: alerting on a Highly Confidential label with Claude's Compliance API**

Anthropic gives one example of using sensitivity label IDs in Claude Enterprise: setting an alert for the ID of a Highly Confidential label. The label here is a Microsoft Purview sensitivity label, a classification that a company uses for its files and email. The feature was in beta as of December 9, 2026, with availability varying by organization.

Suppose an employee uploads a Word file labeled Highly Confidential.

1. Word is one of four file types for which label IDs can be reported. The others are Excel, PowerPoint, and PDF.
2. The upload event in the Compliance API's Activity Feed can include the IDs of sensitivity labels read from the file. They appear in a new field on upload events.
3. The organization's SIEM (security information and event management system) reads that field from the same feed. No new endpoint is involved.
4. If the event includes the Highly Confidential label's ID, it matches the alert that the team set for that ID.

An upload can occur without a match, because not every label or upload is covered.

This method is retroactive, since the team sees the label after the user has uploaded the file. It is one of three ways Claude Enterprise supports these labels. The other two are checking files uploaded to chats and projects in real time with inference hooks, which connect Claude to existing data security tools, and blocking labeled content in the Microsoft 365 connector and Claude for Microsoft 365.